**`MCP_CONNECT_TIMEOUT_MS` in Claude Code**

`MCP_CONNECT_TIMEOUT_MS` sets, in milliseconds, how long blocking MCP (Model Context Protocol) startup waits in a non-interactive Claude Code session. The wait is for the batch of server connections, and it comes before Claude Code snapshots the tool list. The default is 5000. The variable applies in two cases: when `MCP_CONNECTION_NONBLOCKING=0`, or for servers marked `alwaysLoad: true`.

```bash
export MCP_CONNECTION_NONBLOCKING=0
export MCP_CONNECT_TIMEOUT_MS=5000
```